At a media group, the news division and the streaming division each pair their Slack workspace to a separate Claude organization inside one Enterprise Grid. Editor Kofi works in a channel that news shares with the archive team's workspace, which isn't paired to any. An archivist's `@Claude` request gets a notice only she can see, and later Kofi is refused too.

Claude Tag checks the sender's workspaces before acting in a channel shared with an unpaired workspace. When another Claude organization is paired to a workspace in the Grid, Claude doesn't act on requests from people outside your paired workspaces, or from people whose home workspace (the one Slack lists on their account) is paired to the other organization. Those senders can get a notice visible only to them.

Members of your paired workspaces can also be refused. Kofi should use a channel that belongs to a single workspace.